`model` is the body parameter of the Claude Messages API (`POST /v1/messages`) that names the model that will complete the prompt. Among the Opus values, `claude-opus-5-6` and `claude-opus-5-5` are described as powerful intelligence for coding, knowledge work and long-running agents. The values `claude-opus-5`, `claude-opus-4-8`, `claude-opus-4-7` and `claude-opus-4-6` are described as powerful intelligence for long-running agents and coding.

```json
{
  "model": "claude-opus-5-6",
  "max_tokens": 1024,
  "messages": [{"role": "user", "content": "Hello, Claude"}]
}
```